Someone who travels often for a sales job wants to build an app on the side and asks how much of that work other solo builders do away from a desk.

One set of numbers comes from Kostiantyn Vlasenko, who created the stress management app Respiro with Claude Code. In the May 1, 2026 Claude Code Day Zero Questionnaire™, a recurring list of questions for profiled founders, he described his workspace as a three-way split. About 70% of the time he worked on a MacBook connected to an external monitor, keyboard and mouse. Around 20% of the time he used just his laptop, when he was not at home. The remaining 10% or so he worked from his phone, usually when he got an idea and didn't want to wait. These figures are his own approximate description of his habits at that date.